The listing for Financial Analysis, a plugin in the Claude marketplace, includes example prompts for analysis and for review. Its Comps Analysis example, where comps means comparable company analysis, is "Run a comparable company analysis for Stripe against public fintech peers". Its Deck Review example is "Review this pitch deck for errors, inconsistencies, and missing data". The first names a company and a peer group, and the second lists three kinds of problem to look for.